Securities lending information at Clear Street can be checked by asking Claude in plain language. A user can find out whether a stock appears on the easy-to-borrow list, see what inventory is available and review locate orders. Claude reaches this data in the user's Clear Street accounts by way of the marketplace connector called Clear Street Studio.